# How to reset a Claude Tag Slack workspace before dropping it from Terraform

`terraform destroy` does not reset a workspace. In Anthropic's Terraform provider for the Claude Tag API (beta, for Claude Enterprise organizations only), destroying `anthropic_beta_claude_tag_slack_workspace` ends management and leaves the workspace's settings as they are. A reset needs its own apply beforehand.

1. **Check the runner pool.** Read `settings.environment_id` from the workspace data source. For a workspace that stores a restricted runner pool, this is the pool's `ccpool_` ID, and the resource must set `environment_id` to it.

2. **Stop if the pool is restricted.** An empty settings object would clear that ID, so the apply fails with `runner_pool_restricted`. Nothing from that resource's change is stored, so the other settings aren't cleared either.

3. **Consider the effect on `enabled`.** Clearing it makes the workspace inherit the value, and Claude can turn on or off across the whole workspace as a result.

4. **Apply the empty object.**

   ```hcl
   settings = {}
   ```

   The cleared values can't be recovered.

5. **Destroy the workspace resource.**

## Other resources in the same configuration

A destroy is harsher on the neighboring resource types. A Bundle target, which attaches a Bundle to a channel or workspace, detaches its Bundle when destroyed. A destroyed channel resource removes the channel from Claude Tag along with its sessions and memory, irreversibly.

## If routine applies were already failing

An organization owner may have moved the workspace onto a restricted pool. From then on, each apply fails until `environment_id` names the pool, and step 1 supplies the ID.